**Self-test: writing an inventory job for a Claude API organization**

An inventory job lists agent sessions, models, and message batches. Answer each question before reading on.

**1. Where can the sessions part run?** Sessions belong to Claude Managed Agents (the Sessions API is in beta), which is available on Claude Platform on AWS, Amazon Bedrock, Claude Models on Google Cloud (Anthropic managed), and the first-party Claude API.

**2. What walks every session without cursor handling?** The client SDKs' auto-paginating iterator, which follows the `next_page` cursor. With an SDK client in `client` (`$client` in PHP):

- Go: `client.Beta.Sessions.ListAutoPaging()`
- Java: `client.beta().sessions().list().autoPager()`
- C#: `(await client.Beta.Sessions.List()).Paginate()`
- PHP: `$client->beta->sessions->list()->pagingEachItem()`
- Ruby: `client.beta.sessions.list.auto_paging_each`
- Python: `for session in client.beta.sessions.list()`
- TypeScript: `for await (const session of client.beta.sessions.list())`

**3. Can the iterator go backward?** No, it is forward-only. Take `prev_page` from the response and supply it as the `page` parameter by hand. That field exists only on `GET /v1/sessions` and is `null` on the first page.

**4. Do models and batches page with the same fields?** No. The Message Batches API and the Models API, like several Admin API endpoints, accept `after_id` and `before_id` rather than `page`. They report `has_more`, `first_id`, and `last_id` rather than `next_page`.

**5. How does the report show whose credential made each call?** It reads two response headers. `anthropic-organization-id` gives the organization the credential belongs to. `anthropic-workspace-id` gives the workspace it resolved to, such as `wrkspc_01AbCdEfGhJkLmNpQrStUvWx`, and appears for the default workspace too.